Reading a household's brief late on a Friday, an advisor sees that one account was never moved into the family trust. She would like Claude to fix the account on the spot and suggest wording for a trust amendment. The estate-and-tax-brief skill in Anthropic's Claude for Financial Advisors plugin does neither. The skill says it never drafts trust language, gives legal advice, retitles an account or changes a beneficiary. Its only write is to the CRM, the firm's client relationship system: optional follow-up tasks, created from flags that the advisor has approved. She can therefore approve the flag and have it become a tracked follow-up in the CRM. This matches the plugin's general rule that the advisor must explicitly approve any action that writes back to an external system.